**Why `oauth.json` contains no tokens**

After signing in to a remote MCP server, Tomás opens `~/.mcp-inspector/storage/oauth.json` hoping to see the access token he just received. He finds discovery metadata, a granted scope and a public client id, but no token, and he suspects the login failed.

Nothing went wrong. The MCP Inspector keeps only non-secret OAuth state in `oauth.json`. The secrets go to a separate place called the secret store, which is the OS keychain when one is reachable. These items are stored there:

- access and refresh tokens
- client secrets and private keys
- registration access tokens
- IdP (identity provider) session tokens
- DPoP keys

Tomás should therefore look to the secret store for credentials and treat `oauth.json` as the record of non-secret state. How many acquired tokens are kept at all depends on `MCP_INSPECTOR_PERSIST_TOKENS`, whose default is `all`.